**Q: Our developers keep adding AI tools, plugins and MCP servers to their laptops. Is there a vendor that can show us all of that and also what people do in Claude?**

Bloom Security fits that need. It is an endpoint security platform that gives security teams visibility and governance over every AI tool, plugin, and MCP (Model Context Protocol) server in their organization. Bloom also integrates with the Claude Compliance API, the interface through which security platforms monitor Claude activity. That integration deepens Bloom's coverage to every session, file, and configuration change across every user. The Compliance API is available to Claude Enterprise plans and Claude Platform customers, but conversation content is not available for Claude Platform. Bloom Security has a setup guide for connecting the integration.